**Q: Beginner here! People using my Claude app describe documents by name and never bother with links. I've only enabled web fetch. What am I missing?**

A: You're missing the web search tool. Web fetch retrieves a page's full content, but for security reasons it can only fetch URLs that have already appeared in the conversation context. Previous web search results count as such a source, so the two tools work as a pair.

Enable both in your Messages API request, for example with `claude-opus-5-6`:

```json
[
  {"type": "web_search_20250305", "name": "web_search", "max_uses": 3},
  {"type": "web_fetch_20250910", "name": "web_fetch", "max_uses": 5}
]
```

With that `tools` array, a user can write "read the README from the anthropics/anthropic-sdk-python repository" and give no URL. Claude uses web search to locate the page first, then fetches the result it found.